Whenever a Claude API response contains a finished tool call, a warehouse restocking agent executes it and places the supplier order. During review, an engineer asks what happens if the response gets declined after that call has been written.

The agent would place an order that it shouldn't. A refusal can arrive partway through a response, and `content` then still holds the blocks produced before it. One of them can be a complete `tool_use` block, the block in which Claude requests a tool call. The refusal replaces `stop_reason: "tool_use"` with `stop_reason: "refusal"`, and the call must not be run. All of the earlier blocks are incomplete output and should be discarded. In Python, with the agent's own helper functions:

```python
if response["stop_reason"] == "refusal":
    discard(response["content"])
elif response["stop_reason"] == "tool_use":
    run_tools(response["content"])
```